**How the Zoom Video SDK for Windows is organized**

The partner-built folder of Anthropic's knowledge-work-plugins repository on GitHub holds a Zoom plugin for Claude. Among its files is an API reference for the Zoom Video SDK on Windows, at skills/video-sdk/windows/references/windows-reference.md, which draws on https://marketplacefront.zoom.us/sdk/custom/windows/. The reference presents the SDK as a hierarchy five levels deep. A developer starts at `IZoomVideoSDK` and follows return types downward, because many methods hand back the next object to work with.

Level 1 is the entry point, a singleton created like this:

```
CreateZoomVideoSDKObj() → IZoomVideoSDK*
```

Two methods on this object handle setup. `initialize(params)` initializes the SDK, is called once, and returns `ZoomVideoSDKErrors`. `addListener(delegate)` registers event callbacks and returns `void`.

Three more concern the session. `joinSession(context)` joins and returns the session object, an `IZoomVideoSDKSession*`. `getSessionInfo()` returns a pointer of the same type for the current session. `leaveSession(end)` either leaves or ends the session and returns `ZoomVideoSDKErrors`.

The remaining methods give out helpers, each responsible for one feature area:

| Method | Returns | Area |
|---|---|---|
| `getVideoHelper()` | `IZoomVideoSDKVideoHelper*` | Camera and video control |
| `getAudioHelper()` | `IZoomVideoSDKAudioHelper*` | Mic and speaker control |
| `getShareHelper()` | `IZoomVideoSDKShareHelper*` | Screen sharing |
| `getChatHelper()` | `IZoomVideoSDKChatHelper*` | Chat messaging |
| `getUserHelper()` | `IZoomVideoSDKUserHelper*` | User management |
| `getRecordingHelper()` | `IZoomVideoSDKRecordingHelper*` | Cloud recording |
| `getCmdChannel()` | `IZoomVideoSDKCmdChannel*` | Custom signaling |